Anthropic refuses the save that turns on Enterprise Frontier Safeguards (beta) for a Claude Platform on AWS workspace if the Compliance API is off. The reason is a second feature that comes on for the workspace with that save, if it isn't on yet, and that can't start without the Compliance API. This feature records Anthropic personnel access to covered data and can't be switched off once active. It is called Access Transparency.